A browser address that starts with `http://localhost` points to the user's own computer, and if the page there is labeled Claude Science, it belongs to the old, closed Claude Science desktop app. Seeing claude.ai in the address bar means something else: the user is working with the current Claude Science, the version added to Claude.